# Worked example: three users, one missing egress entry

An administrator runs Claude Desktop on third-party (3P), version 20.24353.0. Marketplaces added outside **Code** are fetched in the sandbox of Claude's virtual machine, where the `allowedEgressHosts` key controls reachable hosts. All three devices below run that virtual machine, and `github.com` is not allowed on any of them.

**Dana** adds a marketplace from a public github.com repository on a device whose list names other hosts. She needs `github.com` added, plus any host serving plugin files or npm packages, such as `registry.npmjs.org`. The administrator hesitates, because Claude's web fetch and shell commands could reach those hosts too, and on a host that many organizations share, a command can send data to an outside account.

**Omar** adds a private repository with **Connect GitHub**. The local GitHub connector is set up for github.com, so this succeeds without an entry. Had he opened the repository with an access token, the entry would be required. A GitHub Enterprise server with the connector set up behaves the same way.

**Lee's** device has only the local configuration file, copied there by a script, with `allowedEgressHosts` unset. Lee can add a marketplace from any public HTTPS address. The app opens the marketplace's host, the public hosts it names for its plugins, and `registry.npmjs.org`, only for the commands that fetch the marketplace and its plugins. A list holding only entries for Web Fetch alone or Code sessions alone gives the same result.

To keep those hosts closed on Lee's device, at the cost of also limiting Code sessions:

```json
{ "allowedEgressHosts": [] }
```

To stop both Omar and Lee from adding marketplaces:

```json
{ "userPluginMarketplacesEnabled": false }
```